# A pairing session on resending Linked billing refresh tokens

Two engineers read Anthropic's Python sample for refreshing a customer's OAuth tokens in Linked billing, part of the Claude Platform OAuth beta.

**Priya:** This comment surprised me: "Don't add retries: a late retry ends the customer's link."

**Tom:** Each refresh replaces the refresh token you sent. If the replaced token shows up more than 30 seconds later, the connection ends. So the sample takes a lock per connection, records a hold, permits one fast second request at most, and loops only on the secret-store write.

**Priya:** Why record the hold before anything has gone wrong?

```python
held = replace(tokens, on_hold=True, hold_reason="lost")
save_tokens(connection_id, held)
```

**Tom:** `on_hold=True` says the refresh token might have been used. A process that dies mid-request can't write anything afterward. With the flag already saved, the next call raises `RefreshOnHoldError` and sends nothing.

**Priya:** Then a server error must release it.

```python
def is_lost(response: httpx2.Response) -> bool:
    if response.status_code < 500:
        return False
    refused = (
        response.status_code == 503
        and error_body(response).get("type") == "error"
        and "retry-after" in response.headers
    )
    return not refused
```

**Tom:** Usually not. A `5xx` can come back even though the refresh took effect, so `is_lost()` says True. A `503` missing either mark counts the same way. That result, or a transport error once the request is out, leads to one identical resend straight away, provided that the 4-second deadline hasn't passed.

**Priya:** And if we never connect?

**Tom:** On the first request, `httpx2.ConnectError` or `httpx2.ConnectTimeout` proves that the token stayed here, so the hold comes off and the exception propagates. On the second request it proves nothing about the first, which might have worked. The hold stays and you get `RefreshOnHoldError`.